Imagine a Lead Maintainer of the Model Context Protocol (MCP) who floats a change to the project's governance in conversation and hopes to settle it informally the next day. A colleague points out that this skips every required step.

SEP-2085, created 2025-12-05 and Final, sets four requirements for a governance amendment proposal:

1. It is submitted in writing, with a clear rationale for the change.
2. It includes specific language describing how existing governance provisions would be modified.
3. It allows a comment period of at least five (5) days before voting.
4. It is decided by a recorded vote of Core Maintainers.

The Lead Maintainer therefore writes up the rationale and exact wording, waits five days or more, and holds a recorded vote, which needs two-thirds of all Core Maintainers. The SEP is a historical record of the accepted design.